# Decision guide: gcloud sign-in, a credentials file or a helper script for Claude Desktop on 3P

Claude Desktop on 3P needs Google credentials to reach Claude Models on Google Cloud (Anthropic managed), the Anthropic-operated Claude API billed through Google Cloud. Besides in-app Google sign-in, three methods rely on something you place on each device. All three need Claude Desktop 19.9903.0 or later.

**Choose gcloud sign-in** when users have their own Google accounts and the gcloud CLI. Install the CLI on every device. Each user runs `gcloud auth application-default login` and signs in through the browser, which saves Application Default Credentials locally. Users must run the command again whenever the sign-in expires.

**Choose a credentials file** when you distribute Google credentials yourself. Put a Google credentials JSON file, such as a service account key, at one identical absolute path on all devices. Select **Cloud vendor profile** as the **Credential kind** and enter the path in **GCP credentials file path**. A service account key is a long-lived secret, and anyone able to read the file can act as that service account.

**Choose a helper script** when your own tooling obtains Google access tokens. A helper script is an executable, installed on each device, that prints an access token. Set **Credential kind** to **Helper script** and enter its absolute path. On macOS or Linux, this example works for a user who has already signed in with the gcloud CLI:

```bash
#!/bin/bash
exec gcloud auth application-default print-access-token
```

The token it prints carries all of the user's Google Cloud permissions, so this script is the wrong choice if your users run Code sessions over SSH.

Model listing also differs. With gcloud sign-in or a credentials file you list the models, while with a helper script Claude Desktop finds them.